The OAuth tokens from Mei's document-storage provider stop working after a set time, and she has been noting each deadline in a calendar of her own. As the developer of a research agent for an architecture firm, she would rather record the deadline alongside the token.

An `mcp_oauth` vault credential, which stores an OAuth access token for an MCP (Model Context Protocol) server, has a field for it. When she calls the Claude API's beta endpoint `POST /v1/vaults/{vault_id}/credentials`, she can set the optional `expires_at` to the moment that `access_token` expires, written as an RFC 3339 date-time.

```json
{
  "auth": {
    "type": "mcp_oauth",
    "access_token": "ACCESS_TOKEN",
    "mcp_server_url": "https://docs.example.com/mcp",
    "expires_at": "2030-01-15T18:00:00Z"
  }
}
```

The value must be in the future, so a timestamp that has already passed isn't valid. Mei can also omit the field or send `null`.